**Q: Our cluster rotated its signing keys and every Claude API federated exchange has failed since. I thought Anthropic picks up new keys within a minute. We use `inline` keys, if that matters.**

It matters. The cache refresh you're thinking of applies to the `discovery` and `explicit_url` modes of Workload Identity Federation, where Anthropic fetches the JWKS (your issuer's public keys). With `jwks.type` set to `inline`, Anthropic makes no outbound request and there is no automatic key refresh, so waiting will not help. After your identity provider rotates its signing keys, all token exchanges fail signature verification until you update the issuer configuration with the new JWKS. Supply the new `keys` array of JWK objects:

```json
{ "type": "inline", "keys": [...] }
```